**Which benchmark resembles desk work?**

The product is an assistant for consultants that produces finished memos and analyses. Its developer finds coding and web-search scores of little use and wants evidence about professional work products before choosing an effort level for Claude Fable 5.

Among the benchmarks in Anthropic's "Optimizing for cost and intelligence" guide, GDPval is a close match. Its full title is "GDPval: Evaluating AI Model Performance on Real-World Economically Valuable Tasks," published by OpenAI in 2025. It tests knowledge-work deliverables, and each one is graded against a rubric for its task.

On GDPval, as on three other benchmarks, Claude Fable 5 at default effort gained nothing measurable over `medium`. A Claude model graded Anthropic's run, so absolute scores may differ from published ones. The developer can borrow the method by writing rubrics for real client memos and scoring each setting against them.